Before anyone on your team registers a Cloud Storage bucket through the Claude Platform Admin API, check two things about the credential they will use. First, look at the account behind it, which needs the admin role. Second, look at the access token itself, which needs a specific scope: `org:admin`. These checks cover each request in the Google Cloud Storage setup of customer-owned storage, the Enterprise Frontier Safeguards feature (in beta) that holds Sealed Safety Data in a bucket you own.